The active profile on disk is the last resort for an Anthropic SDK client that received no credential in code. In C# v13, Go v2 and the `fromEnv()` method of Java v3 (Claude API version `2026-10-21`), the workload identity federation variables outrank it, `ANTHROPIC_PROFILE` outranks those, and `ANTHROPIC_AUTH_TOKEN` ranks higher still. Only the first match is used. A one-time warning (stderr for C#, a log entry for Go, `System.err` for Java) appears if the token variable is set alongside the top-ranked variable, which wins: `ANTHROPIC_API_KEY`.